**Preserved thinking and the models that enforce it**

Preserved thinking is the Claude API check under which a replayed `thinking` block remains valid only when the conversation preceding it matches the one recorded in the block's `signature`. Today it applies to Claude Fable 5.2, Claude Mythos 5.2, Claude Fable 5.1, Claude Mythos 5.1, Opus 5.5+, Sonnet 5.5+ and Claude Haiku 5.5. The Prefix checks page carries the model list, and its advice for clients of these models is to go append-only, adding to the conversation without changing what was sent earlier.